While reviewing logs from a Python agent, a platform engineer named Olu notices that the model asked to run one command outside the isolated environment, even though isolation was switched on. He wonders whether something is misconfigured.

This is the default in the Python Agent SDK. The `SandboxSettings` key `allowUnsandboxedCommands` defaults to `True`, which allows the model to request running commands outside the sandbox. The model makes the request by setting `dangerouslyDisableSandbox` in the tool input. That request then falls back to the permissions system, so Olu's permission setup governs what happens next.

If Olu does not want to allow such requests, he sets the key to `False`:

```python
from claude_agent_sdk import ClaudeAgentOptions

options = ClaudeAgentOptions(
    sandbox={
        "enabled": True,
        "allowUnsandboxedCommands": False,
    }
)
```

Entries in `excludedCommands` are a separate mechanism, since they run unsandboxed automatically without model involvement.